Claude Fable 5 makes two gains over Claude Opus 4.8 that matter for agents. In long-horizon autonomy, it stays productive over extended periods and completes multiday, goal-directed runs with strong instruction retention. In delegation, it is significantly more dependable at dispatching and sustaining parallel subagents (agents that take on parts of the work), and it reliably keeps up communication with long-running subagents and with peer agents.